Browser actions in Claude Code may go ahead with no permission prompt and no safety check when the session's permission mode is `bypassPermissions`. This covers actions taken through Claude in Chrome. From Claude Code v2.1.345 onward, it extends to the Browser pane in Desktop as well. Like other tool calls in that mode, these actions can proceed unreviewed.